A travel-booking site uses one Go client for two jobs. Live chat should report failures without resending, so the page can show a fallback. A nightly itinerary summary should keep trying longer.

In the Anthropic Go SDK, `option.WithMaxRetries()` sets how many times a failed Claude API request is retried. The default is 2, and 0 disables retries. Passed to `anthropic.NewClient`, it sets the default for all requests. Passed after the params of a call, it overrides that default for the one request.

```go
client := anthropic.NewClient(
	option.WithMaxRetries(0),
)

message, err := client.Messages.New(
	context.TODO(),
	anthropic.MessageNewParams{
		MaxTokens: 1024,
		Messages: []anthropic.MessageParam{
			anthropic.NewUserMessage(anthropic.NewTextBlock("Summarize this itinerary.")),
		},
		Model: anthropic.ModelClaudeOpus5_6,
	},
	option.WithMaxRetries(5),
)
```

Chat calls use the client as configured and get one attempt. The nightly call shown here allows up to five retries.